**How regulated data changes retention and recording in Claude Enterprise**

Handling regulated data shifts two decisions for an organization deploying Claude Enterprise. First, how long conversation content is kept typically follows regulatory and contractual obligations instead of the company's general data policy; the risk owner decides, and the figure the regulated group needs applies to every member. Second, keeping a record of conversation content is expected rather than optional, which means turning on the Compliance API. Together these make up the choice called "Regulated posture, Compliance API expected."